# Four environment variables affected by Claude Code 2.1.323

The November 12, 2026 release of Claude Code, version 2.1.323, altered when or how the following variables matter.

| Variable | What the release changed |
|---|---|
| `CLAUDE_CODE_DISABLE_1M_CONTEXT` | Setting it to `1` became the way to keep a 200K window for unrecognized model IDs. |
| `CLAUDE_AUTOCOMPACT_PCT_OVERRIDE` | Its reach shrank in Anthropic-hosted cloud sessions. |
| `MCP_SDK_GENERATION` | The value `v1` began selecting a compatibility mode. |
| `CLAUDE_CODE_OVERLOADED_RETRY_MAX_DELAY_MS` | Its maximum rose from 64000 to 300000. |

**Context window.** When Claude Code does not recognize a model ID, it assumes a window size. That assumption went from 200K to 1M. `/autocompact` lets a user compact earlier, and the variable below restores 200K:

```bash
export CLAUDE_CODE_DISABLE_1M_CONTEXT=1
```

Timing matters for other vendors' models that have a smaller window. Once such a session is full it can fail every turn until `/clear`, so the variable belongs in place before the session fills.

**Compaction override.** In Anthropic-hosted cloud sessions, `CLAUDE_AUTOCOMPACT_PCT_OVERRIDE` stopped applying to auto-memory extraction and, in some sessions, to `/btw`. The main conversation continued to follow it.

**MCP client.** Because the v1 MCP client was removed, `MCP_SDK_GENERATION=v1` was redefined to run the v2 client with the earlier handshake and relaxed OAuth sign-in checks.

**Retry delay.** Values above 64000, up to 300000, became allowed for `CLAUDE_CODE_OVERLOADED_RETRY_MAX_DELAY_MS`.